A product manager doubts that people who answer tickets could build anything real, and she asks for a concrete list rather than a slogan.

Anthropic's case study on Gumroad, an e-commerce platform for digital creators, lists six feature developments that the customer support team led using Claude:

- Keyboard shortcuts for replying to tickets, which streamline response times
- Sorting based on creator earnings, which the case study says will improve user experience
- Removal of assigned tickets from the "all" queue, for workflow efficiency
- Support ticket analytics, which provide insights
- Holistic updates to help documentation, for comprehensive user guidance
- Improved purchase lookup, for quicker issue resolution

The case study presents this work as Gumroad's support team proactively improving the platform in addition to addressing queries.